**Q: A colleague told me Anthropic's beta Messages API browser toolset has a dedicated triple-click, handy for selecting a paragraph. Is that true, and what other clicks exist beyond left and right?**

Your colleague has it right. The `triple_click` tool performs a triple left-click, which typically selects a line or paragraph. Two more click tools sit alongside it: `double_click` performs a double left-click, and `middle_click` performs a middle-click. All three act either at a viewport coordinate or on an element by reference, where a reference is an identifier from a prior `read_page` or `find` result. They appear as `BetaBrowserTripleClickToolUseBlock`, `BetaBrowserDoubleClickToolUseBlock` and `BetaBrowserMiddleClickToolUseBlock`, each with `toolset_name: "browser"`.